design-space-explore, a skill in the Claude for Manufacturing plugin, puts a parametric check before anything else. It instructs Claude to read the CAD model's parameters and report which of them actually drive geometry. Where a parameter the engineer wants to vary is not a driving dimension, meaning one whose change regenerates the geometry, Claude is told to stop and say so rather than generate variants that silently ignore it. The details are in `reference/parametric-check.md`.